A malware-analysis assistant saves every conversation so that analysts can resume a case later. To keep storage tidy, the developer strips out reasoning entries that look blank, and a newer reporting job reloads saved cases using a separate, unlinked account.

With Claude Mythos 5.2 (`claude-mythos-5-2`), both habits need to change. The model's responses in the Messages API contain `thinking` blocks, and these should be passed back unchanged on every turn. That includes the empty ones, so the cleanup step that removes them has to go.

The account matters too. The API drops Claude Mythos 5.2 thinking blocks that another account produced, so the reporting job would continue a case without its earlier reasoning. Each stored conversation should be replayed through the account that produced it, or through an account linked to that one. The developer can record the originating account with each case and route the replay there.